**Worked example: a ticket triage bot steps up from Claude Sonnet 5.6 to Claude Opus 5.6**

A support team runs a triage bot on the Messages API with Claude Sonnet 5.6. The bot looks up an order with a tool, then files its verdict by calling a second tool. After the lookup results come back, the application sometimes inserts a system message carrying a supervisor's decision. The team wants to run it on `claude-opus-5-6`. Among their changes are four that apply no matter which model a project starts from.

1. **The supervisor's message.** It is a decision sent in a system message after tool results, so the team adds an introductory line to it. A handoff note sent in the same position would need one as well.
2. **The verdict.** Because the model answers through a tool, the team changes the response handler so that a reply containing no text is treated as a case the code supports.
3. **Refusals.** The team decides what happens when Claude Opus 5.6 refuses a request and configures a fallback. One detail is specific to projects leaving Claude Sonnet 5.5 or Claude Sonnet 5.6: any Sonnet model named as a fallback or an advisor has to be replaced.
4. **Testing.** All of this runs in a development environment first, and production traffic switches only afterward.

The bot also uses context editing. Teams arriving from Claude Sonnet 5.5, Claude Sonnet 5 or an earlier Opus model would check that the agent saves tool results, but that check isn't among the steps for Claude Sonnet 5.6.